**How to tell that compaction really ran in the Claude Agent SDK**

After sending `/compact` to summarize older messages, your code needs evidence that a summary was made. That evidence is one system message, which is absent whenever nothing was compacted. It also tells you the size of the conversation beforehand (`pre_tokens`, for example 1842) and what set the compaction off (`trigger`, for example `manual` after your own `/compact`). Both values live in `compact_metadata`, reached as `message.compact_metadata` in TypeScript and `message.data["compact_metadata"]` in Python. The subtype to match is `compact_boundary`.